**I hit Activate on the Google Cloud Claude page and suddenly I'm being asked for an email address. I thought Google handled access. What's the address for?**

Google Cloud does handle access, but **Activate** launches Anthropic's own setup flow for Claude Models on Google Cloud (Anthropic managed), and that flow needs a contact address. Its first job is immediate: the setup link goes to that inbox, and you open the link to continue creating your Anthropic organization.

Anthropic also uses the address for setup and service notices. There's one conditional use: if you enable HIPAA readiness, Anthropic records the address alongside your acceptance of the Business Associate Agreement (BAA). The address isn't a login, because this offering doesn't allow signing in to the organization by email.